# Keep, Tighten, Reconcile or Remove: Handling Each Line of an Old Claude Prompt

When a prompt moves to a newer Claude model, every instruction gets one of four outcomes. The examples come from Anthropic's run of `/claude-api prompt-audit`, a Claude Code command, on a support-desk agent for Claude Opus 5.

**Keep it when it states what the business wants.** The audit deliberately did not edit the refund window, the tone requirement or the quality bar, and it said so in its output. Alongside that list it gives findings and a diff, which is why you review a patch instead of a rewrite.

**Tighten it when the goal is valid but the wording overshoots.** "Verify twice before submitting" became "Before submitting a refund or an escalation, re-fetch the order and confirm every figure in your reply matches the fresh lookup." The extra pass over the reply was dropped.

**Reconcile it when two rules collide.** The audit found a rule to confirm before every refund next to one to process every eligible refund immediately. It also found a demand for a complete recap paired with a three-sentence maximum.

**Remove it when it only propped up an older model.** The usual suspects are "verify twice," "be maximally thorough," a mandatory step-by-step procedure and a hand-rolled reasoning scratchpad. Newer models follow these literally, adding tool rounds and text you pay for without better accuracy. In the example, a required 6-step script plus "investigate fully even when the ticket looks simple" produced four tool calls for a "where's my package" ticket. The audit also flagged `<scratchpad>` with "reason step by step," since that is now a request parameter rather than prose.